**Read-only mode for Claude Tag**

An organization can manage Claude Tag in two ways. People can change settings by hand in claude.ai and Slack, or a pipeline can set them. A pipeline here means the scripts or Terraform configuration that call the Claude Tag API. That API is in beta, uses the beta header `experimental-claude-tag-2026-10-21`, and is offered only to Claude Enterprise organizations.

When both routes are open, they can conflict. Read-only mode is the organization setting that addresses this: it restricts the manual route, which helps Claude keep the behavior that the pipeline gave it.

Consider a single channel. The pipeline has turned Claude off there, and someone later opens claude.ai and turns Claude on. The outcome depends on the mode:

| Read-only mode | Result of the manual change |
|---|---|
| Off | It takes effect and lasts until the pipeline next sets that value |
| On | claude.ai refuses it |

The restriction does not depend on a person's role. For the kinds of change that the mode covers, claude.ai and Slack turn away everyone, including an organization owner.

Two situations call for the mode. In the first, a team has decided that changes to Claude's settings should flow through its pipeline. In the second, a team has noticed that manual edits keep reversing the values that the pipeline set.